A nurse manager is lending three nurses to a trial of an implanted device and has to block out time on the rota for their preparation. She asks the study team which sessions staff are expected to complete.

The clinical-trial-protocol skill in Anthropic's anthropics/healthcare repository lists five kinds of training under the quality assurance part of protocol Section 10.8:

- The investigator meeting is a site initiation meeting attended by all investigators and coordinators.
- Protocol training gives detail on procedures, eligibility, endpoints and safety.
- eCRF training covers the electronic data capture system.
- ICH-GCP (good clinical practice) training is required for all study staff.
- Device/intervention training covers administering the intervention, especially for devices.

As study staff, her nurses would all need ICH-GCP training, and the skill singles out device studies like theirs for training on administration.